**Q: I'm using Anthropic's clinical-trial-protocol skill for the first time. What goes into the baseline table it plans for the statistics part of my protocol?**

The skill's Step 4 operations reference, in the anthropics/healthcare repository, tells Claude to write protocol Section 9.4.5 around Table 1, a baseline characteristics table with three columns: Intervention Arm, Control Arm and Total. Five groups of variables fill it:

- demographics: age, sex, race and ethnicity
- disease characteristics: duration, stage or severity, and the baseline value of the primary endpoint
- prior treatments
- baseline efficacy measures
- baseline laboratory values

Continuous variables are presented as mean ± SD (standard deviation) and median (range). Categorical variables are presented as n (%), a count with its percentage.